**Agent mode use cases in Claude Code Action**

Agent mode (Automation Mode) in Claude Code Action is streamlined for automation. Its listed use cases are automated PR reviews, scheduled tasks and workflow automation. The example step in `docs/experimental.md` passes `anthropic_api_key` along with a `prompt` that asks for a check of outdated dependencies and an issue if any turn up.

```yaml
- uses: anthropics/claude-code-action@v1
  with:
    anthropic_api_key: ${{ secrets.ANTHROPIC_API_KEY }}
    prompt: |
      Check for outdated dependencies and create an issue if any are found.
    # Automatically runs in agent mode when prompt is provided
```